AWS Access Key and Cross Account Access are the two authentication options for BYOS (Bring Your Own Storage), the Zoom Video SDK feature that saves cloud recordings directly to a customer's Amazon S3 bucket. The `build-zoom-video-sdk-app` skill in the partner-built Zoom plugin for Claude describes the AWS Access Key as the simpler setup. It describes Cross Account Access, which works through IAM role assumption, as the more secure of the two.